A Go service dispatches bike couriers and asks Claude for a short weather briefing per job. The handler needs one answer and one error value, and the team would like to drop its hand-rolled loop that shuttles tool results back and forth.

Anthropic's Go SDK includes a beta tool runner that runs tools when Claude calls them and tracks conversation state. `client.Beta.Messages.NewToolRunner` takes a `[]anthropic.BetaTool` slice first, followed by `anthropic.BetaToolRunnerParams`, whose `BetaMessageNewParams` field holds the model, token limit and messages. Calling `runner.RunToCompletion(ctx)` returns the final message along with an error. Here `getWeather` is a tool defined earlier:

```go
client := anthropic.NewClient()
ctx := context.Background()
runner := client.Beta.Messages.NewToolRunner(
	[]anthropic.BetaTool{getWeather},
	anthropic.BetaToolRunnerParams{
		BetaMessageNewParams: anthropic.BetaMessageNewParams{
			Model:     anthropic.ModelClaudeOpus5_6,
			MaxTokens: 1024,
			Messages: []anthropic.BetaMessageParam{
				anthropic.NewBetaUserMessage(anthropic.NewBetaTextBlock(
					"What's the weather like in Paris?",
				)),
			},
		},
	},
)

finalMessage, err := runner.RunToCompletion(ctx)
if err != nil {
	log.Fatal(err)
}
```

The handler reads the briefing from `finalMessage.Content`.